The lightweight CRM in Anthropic's crm-autopilot skill (Small Business plugin) has only one real difference from the skill's HubSpot path: resolving a contact means matching a row rather than searching an API. Claude is told to match on email address first, then on name and company. When the match is ambiguous, it should ask rather than guess, because a wrongly merged row is harder to unpick in a spreadsheet than in a CRM.